**Support team briefing: answering customers about the Claude login option**

Our recipe-planning app now lets customers sign up or sign in with their Claude account, either on our website or from our connector in Claude. The feature is in beta, so its behavior can change. These are the questions agents should expect, with the facts behind each reply.

*"Do you get my Claude password?"* No. An app that signs people in with Claude never receives their Claude credentials. It receives the name and email address that the customer approves.

*"What am I agreeing to?"* After choosing Claude and signing in, the customer sees Claude's approval page. It shows our app's name and our request: an identifier for their account, and their email address and name, which appear because we request them. Once they approve, the browser comes back to our server and we receive a signed ID token holding those details.

*"Can you now run Claude on my account or charge me?"* The sign-in approval permits neither. It gives our app no ability to use Claude on the customer's behalf and no ability to bill them. Having customers pay for the Claude usage in a product is the job of Linked billing, which is a separate feature.

*"The Claude option worked when I joined, and now I can't get in."* Ask whether the customer belongs to a Claude Enterprise organization. Some people in those organizations can't sign in with Claude, and having signed up that way earlier doesn't exempt them. Direct the customer to the account's other login method. Every account should have one for this reason.